Shift changes at a hotel chain's booking line leave Kenji, who maintains its internal tools, with a weekly chore: add some people to a group, take others out, and swap who oversees it. In the Zoom Contact Center API, a team has agents and supervisors, each managed on a separate path below the team. On both paths the method decides the action, with GET listing, POST assigning and DELETE unassigning.

```
GET    /contact_center/teams/{teamId}/agents       listTeamAgents
POST   /contact_center/teams/{teamId}/agents       assignTeamAgents
DELETE /contact_center/teams/{teamId}/agents       unassignTeamAgents
GET    /contact_center/teams/{teamId}/supervisors  listTeamSupervisors
POST   /contact_center/teams/{teamId}/supervisors  assignTeamSupervisors
DELETE /contact_center/teams/{teamId}/supervisors  unassignTeamSupervisors
```

These six operations come from the endpoint inventory in the Zoom plugin of Anthropic's knowledge-work-plugins repository, which is generated from Zoom's API Hub OpenAPI document. Kenji's script uses the `agents` path for the people joining or leaving and the `supervisors` path for the change of overseer.